**How to Order Your First Calls in Claude Managed Agents**

1. **Create the agent.** Every Managed Agents flow opens with this request:

   ```
   POST /v1/agents
   ```

   The step cannot be skipped, because a session points to a pre-created agent by its ID. Set `model`, `system` and `tools` here, since the agent object is where those settings live.

2. **Have an environment ready.** Environments, found at `/v1/environments`, are templates that define how containers get provisioned. A container is the isolated compute instance in which the agent's tools run.

3. **Start a session.** The `/v1/sessions` endpoint handles the stateful interaction. A session references the agent ID from step 1, the environment from step 2 and your initial instructions.

4. **Attach what the work needs.** Resources are attached at startup and can be files, repos or memory stores. The session also holds vault IDs, which are references to MCP credentials.

5. **Override only where needed.** When one run calls for a different `model`, `system` or `tools` value, the session can override it. The change applies to that session alone.

6. **Work through the event stream.** The session produces a stream of events, and the conversation travels through it in both directions: your events go in and the agent's events come out.

If you reach step 3 without an agent ID, go back to step 1. A session has nothing to reference until the agent exists.